A solo developer, Ravi, is sketching one receiver for all of his Claude Platform notifications. He assumed each payload would have the same fields, and his single data class fits almost none of them.

In the Claude API's beta webhooks, the outer `BetaWebhookEvent` is uniform: `type` is always `event`, and it has `id`, `created_at` and `data`. The `data` field is a union called `BetaWebhookEventData`, meaning that it holds one of many object shapes, each with its own `type` string. The members cover sessions, vaults, vault credentials, agents, deployments, deployment runs, environments, memory stores, user profiles, external keys and External Storage.

Ravi should branch on `data.type`, never on the outer `type`, and then read that member's fields. A `deployment_run.failed` event has `deployment_run_id`, `agent.updated` has `agent_id`, and `environment.created` has `environment_id`. These named fields replace the deprecated `data.id`.